A user's build can fail on a change that leaves running programs intact, if `tsc` alone notices it. Contributors to Anthropic's TypeScript SDK should avoid that kind of change when possible and flag it in the pull request otherwise. To deprecate an option or a name, they mark its doc comment `@deprecated`, and passing a deprecated option produces a logged deprecation message. Both conventions are written in `CLAUDE.md` in the anthropic-sdk-typescript repository.